**`nextPollMs` in SEP-3415**

`nextPollMs` is the rate-limiting control for poll delivery in SEP-3415, the Model Context Protocol (MCP) Events extension proposal created 2026-10-05. Poll delivery is the request/response mode in which a client fetches events with `events/poll`. Through `nextPollMs`, a server controls polling frequency dynamically, and clients SHOULD respect it. It need not be the only limit, because enterprise deployments may impose additional rate limits.